The Hiroshima AI Process (HAIP) Reporting Framework received submissions from both TELUS and Anthropic, which Anthropic's TELUS customer story places among the first in the world. The story dates the submissions to earlier in the year it was published. Through them, the two companies shared proven approaches and best practices for safe and trustworthy AI development, in alignment with the G7 AI Code of Conduct.